Two administrators at a publishing house edited the same team area on the Claude platform at nearly the same moment, and one edit was partly refused. Lena, who maintains their admin tool, wants the error screen to say which setting didn't go through.

The beta Workspaces API on the Claude platform reports this in `BetaWorkspaceChangedConcurrentlyErrorDetails`. The object has `error_code: "workspace_changed_concurrently"` and a `field`, which names the request field whose change was refused:

```json
{
  "error_code": "workspace_changed_concurrently",
  "field": "inference_data_privacy.human_review"
}
```

The documented value of `field` is `"inference_data_privacy.human_review"`, but other values may be returned. The value is a name with no data of its own. Lena shows a friendly label for the documented value and adds a fallback that prints any unfamiliar name as it arrives, so a new value won't break the screen.